`source` is a field on every limit value returned by the workspace endpoint of the Rate Limits API, part of the Claude Admin API. It says where `value` comes from: `{"type": "workspace"}` marks an override stored on the workspace, and `{"type": "organization"}` marks a value inherited from the organization. The endpoint returns overrides only by default, so `source.type` is always `workspace` unless the request passes `include_inherited=true`.